**`invalid_storage_arn` and `sandbox_egress_restricted`**

`invalid_storage_arn` and `sandbox_egress_restricted` are two of the error codes that the Claude API's beta Delete External Storage endpoint can return in `error.details.error_code`. `invalid_storage_arn` comes with HTTP status 400, and `sandbox_egress_restricted` comes with HTTP status 403. The endpoint's other two specific codes are `external_storage_in_use` and `external_storage_in_workspace_policy`, both HTTP 400.